**Who keeps an MCP tunnel's server certificate current?**

The answer depends on who issued it. If the setup component issued the server certificate for your Claude Enterprise MCP tunnel, confirm that renewal runs. If your team issued it from its own certificate authority, nothing will renew it for you, and tunnel requests stop working on expiry. Tunnels in that second group are using their own certificates, and someone has to renew the certificate by hand.